**Three questions from the bookkeeper**

A craft brewery's inventory assistant is switching from Amazon Bedrock to Claude Platform on AWS. The bookkeeper asks the developer who will send the bill, whether the spend still counts toward the company's AWS commitment, and whether the negotiated price follows.

- **Invoice:** AWS remains the invoicing party. The channel changes, though: charges come through AWS Marketplace rather than as a native AWS service.
- **Commitment:** AWS commitment retirement stays the same after the move.
- **Price:** Negotiated discounts and AWS Marketplace private offers are not transferred automatically between Bedrock and Claude Platform on AWS.

Only the last answer calls for action. The brewery should work with its Anthropic account representative to set up commercial terms specifically for Claude Platform on AWS.